**No ID to look up**

A hotel chain was adding a brand-new concierge-script plugin when the network dropped, so the response with the plugin's ID never arrived. The developer is about to write a search routine to see whether the plugin exists.

The Plugins API on Claude Platform has a simpler check for a failed Create a plugin request: send the create again. A marketplace normally holds only one plugin with a given name, so the response tells you what happened.

* Success means that the first attempt almost certainly stored nothing, and you go on with this response.
* `409 plugin_name_taken` means that you must check whether the existing plugin came from your first attempt.
* Any other response is handled by its status, like any failed upload.

Do not resend after `503` with `error_code: "registration_pending"`. In that case the plugin was created, and you upload the files as a version of `details.plugin_id`.